**Q: Can I point a Managed Agents webhook at `http://localhost:8080` while I'm developing?**

No, that address fails all three URL requirements. A Managed Agents webhook endpoint is the address that Anthropic POSTs to when a resource such as a session changes state, and its URL must:

- use HTTPS, so plain `http://` is out;
- be on port 443, so 8080 is out, and so is HTTPS on a port such as 8443;
- have a publicly resolvable hostname, so `localhost` and names known only to your internal network are out.

A URL shaped like `https://hooks.example.com/webhook` meets the rules, provided that the hostname resolves publicly. You enter it in the Console under **Manage -> Webhooks**.